# Incident review: Claude API calls rejected after an SDK upgrade

**Summary.** In this illustrative incident, a team upgraded the Claude Python SDK in a service whose traffic passes through an internal gateway. Every call then returned 401 `authentication_error`.

**First theory: no credential at all.** A request that lacks both an `x-api-key` and an `Authorization` header does get a 401 from the Claude API. However, the Python and TypeScript SDKs fail before sending when no credential is configured, which leaves no 401 to catch. The service was catching real 401 responses, so the SDK had found a credential.

**Second theory: a bad key.** An invalid key format, a revoked key and a deleted key all produce 401. The key was well formed and active.

**Third theory: competing environment variables.** With `ANTHROPIC_API_KEY` and `ANTHROPIC_AUTH_TOKEN` both set, the API key takes precedence, so a stale key fails even beside a valid token; some older SDK majors send both headers. The cure would have been to unset the unintended variable, but only `ANTHROPIC_API_KEY` was defined on these hosts.

**Cause.** The new SDK release sends API version `2026-10-21` by default. SDK and `ant` CLI releases with that default put the API key in `Authorization: Bearer`. The gateway read only `X-Api-Key` and never saw the key.

**Why a neighboring service was unaffected.** It used a Microsoft Foundry client, and those clients do not send the key as `Authorization: Bearer`.

**Resolution.** The gateway was changed to read the `Authorization` header, and the calls succeeded with the same key.